**Choosing or switching off translation for Zoom live transcription**

One integer decides the translation target for live transcription, the automatic speech-to-text feature, in the Zoom Meeting SDK for Windows. The value -1 turns translation off, and the value 1 means Chinese. Both meanings are documented in a code comment in the Zoom plugin's captions example in anthropics/knowledge-work-plugins, which itself selects Chinese. The app gives the value to the caption controller through `IClosedCaptionController::SetTranslationLanguage(int)`, which returns an `SDKError`.

```cpp
err = g_captionController->SetTranslationLanguage(1);   // Chinese
err = g_captionController->SetTranslationLanguage(-1);  // disable translation
```